**A token is hidden in the approval text but visible in the debug panel**

Omar built an approval dialog for a deployment assistant. The summary line masks an API token in a command, yet his debug panel, which prints the tool's raw arguments, shows the token in full.

In the Claude Agent SDK for TypeScript, `canUseTool` is the permission callback, and it is passed both a `description` and the tool call's `input`. Version 0.3.326 improved how secrets are masked in the `description`. The `input` itself was left unchanged.

For text shown to the person approving, Omar should use `description` on 0.3.326 or later. The improved masking doesn't extend to `input`, so wherever his app prints or stores `input`, any masking has to come from his own code.